**How official MCP extensions are grouped**

Related official extensions of the Model Context Protocol (MCP) are collected by area, with auth, transport and financial services as examples of such areas. Each group is held in a repository that the core maintainers create at their discretion inside the `modelcontextprotocol` GitHub organization, and its name starts with `ext-`, as https://github.com/modelcontextprotocol/ext-auth does. SEP-2133, created on 2025-01-21 and preserved as a Final record of the accepted design, called this an extension repository.